To avoid paying twice for identical lookups, a crossword-hint game built in Java computes a fingerprint of each outgoing Claude request, headers included. The fingerprinting lives in an interceptor, code that handles a request on its way out. Once the team upgrades the SDK, none of the new fingerprints match the stored ones.

The header set visible at that point has grown. In the Claude API Java SDK version that uses API version `2026-10-21`, the client adds the default `anthropic-version` header before interceptors run, so they see it. Under v2 the backend attached the header after interceptors had finished, and the fingerprint never included it. The team can regenerate its fingerprints or leave that header out of the calculation.

An interceptor that sets its own version must now call `replaceHeaders("anthropic-version", version)`, because `putHeader` adds a second value.